**Failed controls: one side has the record, the other does not**

An entry from the Compliance API's Security posture endpoint reading `failed` with `current_value` `null`, while your newest stored activity has another value or none exists, means a Failed attestation is missing from your store. Apply the placeholder rules (a placeholder stands in for the missing record) and act once when `status` stops being `failed`. The reverse is Expected: you hold the Failed activity, `attestation` is `null`, and `status` is `failed`, an automatic check's status, or `not_attested` starting at `review_date` (UTC). From that date, act once on leaving `failed`. The activity value involved is `control_failed`.